A general-purpose assistant on `claude-opus-5-6` with the built-in tools is the first agent that the self-hosted Claude Managed Agents quickstart has you create. You write its definition as Markdown, with settings in the frontmatter and `You are a helpful assistant.` as the body:

```markdown
---
name: Quickstart agent
model: claude-opus-5-6
tools:
  - type: agent_toolset_20260401
---

You are a helpful assistant.
```

Name the file `quickstart-agent.md`, and hand it to the `ant` CLI:

```bash
ant apply --yes quickstart-agent.md
```